Invalidated `thinking` blocks can come from an application's own edits to its conversation history on the Messages API. Solving that problem means locating the responsible edits, measuring them, and then correcting them. Anthropic's `claude-api` skill, an open-source Agent Skill for building with the Claude API, covers all three steps under a single subcommand, which a developer types as `/claude-api preserved-thinking-migration`.